A team whose LLM gateway isn't LiteLLM still has to admit only those bearer tokens that its tenant issued for the application registered for Claude Desktop single sign-on. Three values carry over unchanged from the LiteLLM setup: the issuer, the audience, and the JWKS URL that LiteLLM stores as `JWT_PUBLIC_KEY_URL`. The LiteLLM step of creating user records doesn't apply to other gateways. On Azure API Management, Envoy, or Kong, the three values go into a JWT validation policy.